**A colleague told me the Yardi Deal Manager plugin for Claude has just one catch-all tool for looking up deals. Is that correct?**

No, the Yardi Deal Manager plugin for Claude provides six separate deal tools, all beginning with `dm_deals_`:

```
dm_deals_get_active_deals
dm_deals_get_deal_activities
dm_deals_get_deal_economics
dm_deals_get_deal_id
dm_deals_get_deal_information
dm_deals_get_deal_stage_history
```

Going by their names, the six cover active deals, a deal's activities, its economics, its ID, its information and its stage history. Your colleague may have had `dm_deals_get_deal_information` in mind, but that is one tool among six. Together the deal tools form the largest group among the 14 tools that the plugin lists in the Claude marketplace.